**Q: I came across something called ToolUniverse in the Claude marketplace. What is it, and does it only work with one particular model?**

ToolUniverse appears in the Claude marketplace as a plugin, the ToolUniverse connector. Its listing describes it as "an ecosystem for democratizing AI scientists" and says it comes with 600+ scientific tools. As for your second question, ToolUniverse is not built around a single model. The listing presents it as an ecosystem for creating AI scientist systems from any large language model (LLM), and the marketplace page offers an "Add to Claude" option for using it with Claude.